A startup adviser has thirty seconds to explain to a client how a hosted agent is put together, and diagrams are not an option on a phone call. Anthropic's engineering post "Scaling Managed Agents: decoupling the brain from the hands" supplies a compact framing for Claude Managed Agents (CMA).

As summarized in the example bank of the launch-your-agent skill, the architecture has three parts. The brain is the model plus the harness. The hands are the sandbox. The session is the persistent event log. The bank recommends the post as the architecture story and calls it useful framing language for explaining CMA to a founder in one breath. The full post is at anthropic.com/engineering/managed-agents.